**I switched to adaptive thinking on Claude Opus 5.6. Where does my thinking token budget go now?**

It goes away. In adaptive thinking, the Claude API mode where Claude determines when and how much to think, you control depth with the `effort` parameter and not with a token budget. The parameter lives inside `output_config`, which is separate from the `thinking` object. In Python:

```python
import anthropic

response = anthropic.Anthropic().messages.create(
    model="claude-opus-5-6",
    max_tokens=16000,
    thinking={"type": "adaptive"},
    output_config={"effort": "medium"},
    messages=[{"role": "user", "content": "Plan a no-downtime move of a 2 TB orders table."}],
)
```

There are five levels. Ordered from the least thinking to the most, they are `low`, `medium`, `high`, `xhigh`, and `max`. The top two depend on the model, so check that yours supports `xhigh` or `max` before sending either one.